**`user_message_uuid`, `user_message_uuids` and `resume_reason` on assistant messages**

`user_message_uuid` and `user_message_uuids` are optional fields on `SDKAssistantMessage` in the TypeScript Agent SDK. Claude Code sets them on the first assistant message of a turn, and only under certain conditions, so they can be missing. `resume_reason` accompanies them in one situation: when the turn continues an earlier turn that a restart interrupted, the assistant messages holding those two fields hold `resume_reason` as well.

```typescript
// optional fields of SDKAssistantMessage
user_message_uuid?: string;
user_message_uuids?: string[];
resume_reason?: string;
```